**`max_uses` on `web_search_20250305`**

`max_uses` is an optional number on the `web_search_20250305` tool definition in the Claude API beta Messages endpoint (`POST /v1/messages`). It sets the maximum number of times the web search tool can be used in the API request. The smallest accepted value is 1. In this definition, the tool can be used at most five times in the request.

```json
{"type": "web_search_20250305", "name": "web_search", "max_uses": 5}
```